**`input_tokens` is the full prompt size, right? My compaction trigger stopped firing after I turned on prompt caching.**

With prompt caching on the Claude API, it isn't the full size. `usage.input_tokens` covers just the tokens that come after the last cache breakpoint, so a trigger built on it undercounts the conversation. To decide when to send an on-demand compaction request (beta `compact-2026-09-04`, which has Claude summarize the history), add the two cache fields to your estimate:

```text
next request size ≈ input_tokens
                  + cache_read_input_tokens
                  + cache_creation_input_tokens
                  + output_tokens
```

All four values come from `usage` on the most recent response. Compare the total against a limit you set below the model's context window, and compact once it passes that limit.